**Q: Did Anthropic ever publish anything about training Claude for hardware work, like circuit boards?**

Yes. On December 12, 2025, Anthropic published an article titled "Making Claude a better electrical engineer." It describes a joint initiative with Diode Computers, a company that designs and manufactures custom circuit boards with AI. The two companies set out to understand and improve Claude's ability to auto-generate reference designs, which are schematics showing a chip together with the supporting components it needs to operate. The article was written collaboratively by Davide Asnaghi and Lenny Khazan of Diode Computers and Connor Jennings, David Hershey and Nicholas Marwell of Anthropic.